Deferring only some enabled members of a computer use or browser use toolset produces an `invalid_request_error` from the Claude Messages API, and so does deferring at the entry level. The toolset is loaded and expanded as a single definition under tool search, so enabled members must agree. Once they all defer, only a non-deferred tool search tool declared in that request can surface the toolset. Deferred definitions stay outside the cached prefix, so the `cache_control` breakpoint belongs on a non-deferred tool instead of the toolset entry. The per-member setting in `configs` that governs this is `defer_loading`.